Mei administers a self-hosted GitLab instance for a robotics lab. She copied a sample pipeline job that signs in to AWS, noticed an address ending in `example.com`, and can't find where the job's sign-in token is supposed to come from.

The job is the Amazon Bedrock example for Claude Code GitLab CI/CD, a beta integration maintained by GitLab. She doesn't create the token herself. GitLab mints the job's OIDC token, its proof of identity toward AWS, from the `id_tokens:` block and exposes it as `GITLAB_OIDC_TOKEN`:

```yaml
id_tokens:
  GITLAB_OIDC_TOKEN:
    aud: https://gitlab.example.com
```

The `aud` line is the one to edit. Mei sets it to the audience value configured on the IAM OIDC identity provider in AWS, which may be, for example, her GitLab instance URL.